Headroom is required when a compaction trigger on the Messages API is meant to hold prompts under a price threshold, such as the 100,000 tokens above which Claude Haiku 5.5 charges long context prices. The trigger is the prompt size at which a conversation is summarized, and the summary is written from a prompt that has already reached it. In Anthropic's October 21, 2026 test on Claude Haiku 5.5, with 10,000-token user turns, that prompt plus 44 extra tokens ran as much as 7,269 tokens past the trigger.